Five regional Claude organizations, five stored keys, one spreadsheet: that is how a grocery cooperative's developer currently counts the add-ons each region uses. All five organizations are linked under one parent, and the developer would prefer a single credential.

Whether one key suffices in the Plugins API depends on its scope. Keys with `read:plugins` or `write:plugins` are confined to the organization where they were created. A key with `read:org_audit` or `read:compliance_org_data` that was created for all linked organizations can also read any linked organization with access to the API, selected through the `organization_id` query parameter. The `read:compliance_org_data` scope works only while the Compliance API is on.

The counting job can therefore run on one key. Uploading or deleting plugins still takes a `write:plugins` key from each region. Access requires Claude Enterprise; Claude Console organizations and those with HIPAA readiness enabled are excluded.